A campsite-booking assistant reaches Claude through LiteLLM, and its web widget gives up if no words appear quickly. The developer expects the upgrade to be a one-line edit.

That edit is the first step for Claude Sonnet 5.6:

```json
{"model": "claude-sonnet-5-6"}
```

After updating the model ID, the developer confirms that each layer in the request path supports the model: the platform, the deployment, the region, the SDK, and any gateway.

Waiting time is the second concern. An app should show progress and avoid timeouts if it uses LiteLLM, streams thinking summaries, or has a client that waits for text. The campsite assistant meets two of those three conditions, so the widget needs a progress indicator and its short timeout needs fixing. These steps apply to Messages API code from every starting model.